**Finding the release for Managed Agents deployments, credentials, webhooks and more**

Working with deployments or with credentials held as environment variables in Claude Managed Agents calls for the Anthropic TypeScript SDK support that appeared on 2026-06-09, in 0.104.0. If the goal is instead to use multiagents, outcomes, webhooks or the validation of vaults, the relevant support is about a month older. It was released on 2026-05-06 as version 0.95.0.